**Can deleting a domain from a Claude Tag Bundle ever come back as a 409 conflict? I'd like my script to cover that case if it can.**

Yes. The Delete Bundle Domain method of the beta Claude API, `DELETE /v1/organizations/claude_tag/bundles/{bundle_id}/domains/{domain_id}`, can respond with HTTP status 409 and the error code `slack_channel_set_up_settings_conflict`. Your script finds that code in `error.details.error_code` of the response body. Among the method's own error codes, it is the only one paired with 409; the others come with status 400 or 403. General Claude API HTTP errors remain possible on the same call.